Support staff ask what a customer was told last time, finance asks which assumptions the last forecast approved, compliance and risk teams ask which assessments a change reopens, and on-call engineers ask whether an alert fits a known failure mode. One Claude Cowork pattern serves all of them: a skill from a tailored plugin or the user's own description that knows where decisions are kept, a schedule, a brief checked against its cited line, and a connector to record the outcome. It is the same briefing setup that legal teams use with `/brief`.